**Q: I assumed Spring.new was one more AI coding tool aimed at developers. Isn't it?**

No, its intended users are people who are not developers. Anthropic's customer story says Spring.new recognized that AI models could generate functional code, but that existing solutions still required technical expertise. The company's platform lets business teams build applications through natural language prompts, using Claude on Google Cloud's Vertex AI. CEO Amitay Gilboa explained the reasoning: "We believe that people who are not developers still have a lot to say about what tools they need. If we allow them to make their imaginations a reality, we can unlock so much potential for businesses."